Grace's repository has a `src` folder at the top and another inside each of its packages. She wants Claude Code to edit all of them without prompting, but her allow rule `Edit(src/**)` covers only the top one.

To allow a directory name at any depth, she writes `**/` in front of it:

```json
{
  "permissions": {
    "allow": ["Edit(**/src/**)"]
  }
}
```

`Edit(**/src/**)` matches at any depth whether it is an allow, ask or deny rule. Only relative patterns with one directory before `/**`, like `src/**`, change depth by rule type, matching deeper in deny and ask rules. Every other shape behaves identically in all three. `Edit(/src/**)` and `Edit(src/components/**)` match only at their anchored location, so Grace could use `Edit(/src/**)` in a deny list when she means the top-level folder and not nested copies such as `vendor/pkg/src/`.